A podcast transcription startup cleans up its transcripts with an older Claude Opus model on Microsoft Foundry. The developer wants to upgrade and has begun searching the repository by hand for every place tied to the old model.

Claude Code can carry out the migration of the project's code to a newer model. The developer enters this command in Claude Code:

```text
/claude-api migrate this project to the latest Claude Opus model
```

One Foundry detail deserves a check alongside the code changes. Requests to Claude in Microsoft Foundry identify a deployment, the model instance created in the Foundry portal, through the `model` parameter. The newer model needs its own deployment before it can be called, and the migrated code must pass that deployment's name, which matches the model ID unless it was customized.